**`client.beta.environments.work.stop` (Python SDK)**

`client.beta.environments.work.stop` with `force=True` force-stops a session's work item on self-hosted Claude Managed Agents. A work item is the session's entry in the environment's queue. An administrator makes the call with the session's ID and its environment's ID:

```python
client = Anthropic()

work = client.beta.environments.work.stop(
    "sesn_local_011CZkZAtmR3yMPDzynEDxu7",
    environment_id="env_local_01595EKxaaTTGwwY3kyXdtbs",
    force=True,
)
print(work.state)
```

Check that `work.state` is `stopped`. The call ends the worker's token for the session, and a deleted session gets a `404` error.